**Error codes of Update Plugin**

Update Plugin (`POST /v1/organizations/plugins/{plugin_id}`), in the Claude Enterprise Plugins API, can return the general HTTP errors and also six specific codes. Each appears in the response body as `error.details.error_code`:

- `cmek_key_disabled`: HTTP 400
- `cmek_key_network_blocked`: HTTP 400
- `scan_failed`: HTTP 400
- `sandbox_egress_restricted`: HTTP 403
- `scan_pending`: HTTP 409
- `skill_name_taken`: HTTP 409